A news site's captioning service downloads every photo, wherever it lives, and converts it to one long encoded string before asking Claude for a caption. Many of those photos already sit at web addresses, and some were uploaded to Anthropic earlier.

The Claude API C# SDK offers a source type for each case. An image is an `ImageBlockParam`, and its `Source` is one of three types:

- `Base64ImageSource` carries the image inline as base64 data, which suits files the service holds itself.
- `UrlImageSource` carries a URL, which suits photos that are already hosted.
- `FileImageSource` carries a Files API id, which suits images uploaded through the Files API.

For a hosted photo, the download step goes away:

```csharp
new ImageBlockParam { Source = new UrlImageSource { Url = "https://example.com/parade.jpg" } }
```

Whichever source is chosen, the block goes in the message's `new List<ContentBlockParam> { ... }`, since a bare `[...]` there is error CS9174.